**Dynamic filtering in the Claude Messages API**

Dynamic filtering is used by `web_search_20260209` and later and by `web_fetch_20260209` and later on `/v1/messages`. It relies on code execution, and it is eligible for neither zero data retention (Legacy ZDR or Enterprise Frontier Safeguards ZDR, which is in beta) nor HIPAA readiness. Those tool versions therefore sit outside ZDR by default. To turn dynamic filtering off, set this field on the tool:

```json
"allowed_callers": ["direct"]
```

Web fetch remains ineligible for HIPAA readiness even with this setting.